Two data engineers compare notes on jobs they started through claude.ai connectors, one from a Claude Code cloud session and one from a claude.ai chat. Both jobs were MCP tasks, long Model Context Protocol tool calls that run on the server, and both ended with Claude reporting a problem. The two reports call for different steps.

Wei was told that tracking stopped after failed status checks. His job can still be running, so he asks Claude to check it again. If that brings no result, he asks Claude to find the outcome using the server's other tools.

Fatima was told that the server no longer knows the task. Her result may be lost. Before she runs the job a second time, she has Claude use the server's other tools to find out how the first run turned out.